One plugin is named as retired in the plugins README of the `anthropics/claude-code` repository on GitHub. After explaining that Anthropic's Claude Code plugins are developed in claude-plugins-official and are still listed by the `claude-code-plugins` marketplace, the README records the retirement in a single sentence. The plugin it names is `claude-opus-4-5-migration`.